The Update Plugin endpoint, `POST /v1/organizations/plugins/{plugin_id}`, works only on Plugins that the organization owns. It changes and pins the stored version that is served to members, and it does not do this for a member-owned Plugin: such a request is refused with HTTP 403. An organization-owned Plugin shows `"type": "organization"` in the `owner` field of its Plugin object. The endpoint is part of the Plugins API, which is available to Claude Enterprise organizations only.